Ten seconds into the future and two hours into the past are the offsets to apply when timestamping a Zoom Meeting SDK signature for security. The expiration claim `exp` gets the first, the issued-at claim `iat` gets the second (7200 seconds), and `tokenExp` simply repeats `exp`.

```javascript
const iat = Math.floor(Date.now() / 1000) - 7200;
const exp = Math.floor(Date.now() / 1000) + 10;

const payload = {
  sdkKey: SDK_KEY,
  mn: meetingNumber,
  role: role,
  iat: iat,
  exp: exp,
  tokenExp: exp
};
```

The Meeting SDK authorization reference in the Zoom plugin recommends this pattern under the name short-lived tokens.